**Token verification in the Claude Tag Custom Gateway sample**

The Claude Tag Custom Gateway sample, in the GitHub repository anthropics/claude-tag-wif-gateway-sample, is unmaintained reference code for a gateway that receives a Claude Tag identity token as a bearer token on each request. Its verification rests on a restricted algorithm, keys separated by issuer, and a time limit on trusting those keys.

ES256 is the only signature algorithm the gateway accepts. Tokens with `alg=none` and algorithm-confusion attempts are turned away before any key lookup.

Signing keys are stored per issuer. The token's `iss` claim, which names its issuer, decides which keys apply, and that claim must exactly equal an accepted issuer. A token that names any other issuer is rejected before key lookup, and no token is ever checked against the keys of a different issuer.

Fetched keys have a limited life. The gateway trusts them for at most one hour after the last successful fetch, a period called the key age limit and set by `MAX_KEY_AGE_SECONDS` in `gateway/constants.py`. Past that point, the issuer's tokens receive 503 until a fetch succeeds, which stops an issuer outage from keeping a withdrawn key accepted indefinitely. Fetches happen only when a request arrives. A gateway that has been idle for longer than the limit therefore refetches on its next request and returns 503 if the fetch fails.

This behavior follows a rule that applies across the sample: it fails closed, meaning that a failed condition rejects the request. A missing token, a bad token, an unmapped agent, an unknown service and a missing downstream credential all lead to rejection. Error responses are generic and never repeat token contents, and the authorization log records a subject only when the token carrying it verified.